`Get`, `Update` and `Remove` on `client.Organization.Workspaces.Members` act on a single workspace member in the Anthropic Go SDK. They send GET, POST and DELETE respectively to /v1/organizations/workspaces/{workspace_id}/members/{user_id}. The positional string in all three is `userID`, not the workspace ID, and each method has its own params type. `Get` and `Update` return `*anthropic.WorkspaceMember`, whereas `Remove` returns `*anthropic.OrganizationWorkspaceMemberRemoveResponse`.

```go
client.Organization.Workspaces.Members.Get(ctx context.Context, userID string, query anthropic.OrganizationWorkspaceMemberGetParams) (*anthropic.WorkspaceMember, error)
client.Organization.Workspaces.Members.Update(ctx context.Context, userID string, params anthropic.OrganizationWorkspaceMemberUpdateParams) (*anthropic.WorkspaceMember, error)
client.Organization.Workspaces.Members.Remove(ctx context.Context, userID string, body anthropic.OrganizationWorkspaceMemberRemoveParams) (*anthropic.OrganizationWorkspaceMemberRemoveResponse, error)
```